The Chief of Staff breakout in Anthropic's agent-sdk-workshop opens with a role-play scenario. You act as chief of staff to the CEO of a startup, and the board meets tomorrow. The agent you build has to pull the right information together and produce something the CEO can actually use. The standard it is held to is 90 seconds of reading rather than 20 minutes of back-and-forth.